Two founders are writing a small relay server so that their startup's Claude Code requests pass through one place. With a week to ship, they are deciding which routes can wait. One of them worries that Claude Code needs a way to measure how full a conversation is.

On an LLM gateway for Claude Code, the token-counting endpoints are optional in all three API formats: `/v1/messages/count_tokens` for Anthropic Messages, `/model/{model}/count-tokens` for Amazon Bedrock InvokeModel, and `count-tokens:rawPredict` for Google Cloud's Agent Platform rawPredict. If the gateway omits the endpoint, Claude Code estimates context usage from character counts. The founders can ship the inference routes first and accept an estimate.

Anthropic's self-hosted Claude apps gateway has an exception: in some sessions there, Claude Code can answer a `501` from token counting with a billed model request.